An operations manager at a digital agency keeps an inventory of every tool that staff can reach through Claude. She has logged the keyword and brand-monitoring tools from a search analytics plugin and needs to know what remains.

On its Claude marketplace listing, the Ahrefs plugin ("SEO & AI search analytics") shows five management tools in addition to its Brand Radar and Keywords Explorer groups:

- `management-projects`
- `management-project-keywords`
- `management-project-competitors`
- `management-keyword-list-keywords`
- `management-locations`

Four more tools are listed outside those groups:

- `batch-analysis`
- `doc`
- `public-crawler-ips`
- `public-crawler-ip-ranges`

That gives her nine further entries. Two pairs are easy to confuse when copying names: `management-project-keywords` is separate from `management-keyword-list-keywords`, and `public-crawler-ips` is separate from `public-crawler-ip-ranges`. She records each one on its own line.